**Post-incident review: a logo refresh that blocked new customers**

**Summary.** For part of a week, new customers couldn't link their organizations to our live Linked billing app. Linked billing, a beta feature of Claude Platform OAuth, lets an app bill its Claude API requests to a customer's organization. Our organization doesn't have invoiced billing, so Anthropic reviews certain changes.

**What happened.** An Admin uploaded a new logo on the **Appearance** tab in the Claude Console. He remembered the testing phase, when a logo saved the moment it was uploaded or removed. That is also the behavior in **In review** and **Not approved**. On a live app a dialog box opens instead. Canceling would have kept the old logo, but he clicked **Send to review**.

**Why it mattered.** The logo is one of four reviewed properties, along with the name, the homepage and the redirect URIs. Changing any of them on a live app restricts new connections to test users until Anthropic approves, and a rejection would have left that restriction in force.

**What customers saw.**

- The new logo appeared right away. A change applies once the Console saves it, even though the status reads **In review**.
- Organizations that had already linked stayed linked, and requests billed to them went through.
- One customer unlinked and tried to link again. During the review that works only through a person on the app's **Test users** list.
- Changes to spend caps fell under the rules for caps while testing.

**Action items.** Logo, name, homepage and redirect URI edits now get scheduled away from onboarding pushes. Edits to permissions or client authentication are exempt from that schedule because they start no review.